A 400 error that appears after moving a Claude Messages API integration to API version `2026-10-21` or later may come from a leftover parameter. From that version on, no model accepts `temperature`, `top_p` or `top_k`. The same error can also show up on older API versions with Claude Mythos Preview or with Claude 4.7 and later models. The fix is to delete `temperature`, `top_p` and `top_k` from the request and use prompting to guide Claude instead.